# Worked example: a company that both builds and uses AI

Consider an in-house lawyer setting up the ai-governance-legal plugin from Anthropic's claude-for-legal repository. Her company sells an AI product in the EU under its own brand and also uses a third-party AI tool internally. She runs the cold-start interview in Claude Cowork.

The connector check shows Google Drive is not connected. Following the skill's example guidance, she could go to Settings → Connectors → Add → Google Drive → sign in (in Claude Code she would add the Drive MCP to her config or use `/mcp`). She skips it and will paste policies and assessments directly, giving up the policy-monitor skill's automatic crawl of her AI impact assessment folder.

Part 1, "Builder, deployer, or both?", takes 3-4 minutes. It asks first what the company does, since SaaS vendors, hardware distributors and services firms need completely different playbooks. She pastes the "about" page. The company website, its Wikipedia article, the latest 10-K or a one-sentence summary of what is sold, to whom and how would also have served.

No single EU AI Act role fits, and the skill does not look for one: it assesses role and risk tier per system and builds an inventory. The company developed the branded product and placed it on the EU market under its own name, which matches the skill's definition of a provider. It uses the internal tool under its own authority for professional purposes, which matches deployer, the role the skill calls most common inside companies.

Being on both sides, she is asked which is the larger governance surface area, and the interview goes deep there first. An unapproved chatbot she mentions enters the use case registry as `[UNDOCUMENTED — NEEDS TRIAGE]` for the triage skill.